Three parts of a Claude API request deserve inspection when a returned thinking block is refused: the `system` value, the `tools` value, and every message ahead of the block. Each should be compared with the version sent at the time the model generated that block. The refusal comes from a failed prefix check and arrives with status 400 and type `invalid_request_error`. Its leading `messages.{i}.content.{j}` path points to the first failing block, and its text says "Invalid `signature` in `thinking` block. The block is bound to a different conversation."